"Sync automatically" is a setting for GitHub-synced plugin marketplaces, which owners on Claude's Team and Enterprise plans use to distribute plugins (kept in a GitHub repository) to their organization. The setting is on by default, and it can be switched off during the GitHub creation flow. Connecting the repository starts a first sync automatically. Later, the "Re-sync" control on the marketplace is always available for starting a sync by hand, so an admin can bring the marketplace up to date with the repository without waiting for an automatic trigger.